**Q: Setup token for a Claude Enterprise MCP tunnel: always required? What can someone do with it?**

It isn't always required. The Owner skips it when the engineer uses their own certificates, meaning their own server certificate or their own certificate authority (CA).

Whoever holds a setup token can add or revoke a CA on the tunnel, so treat it as sensitive.

When you do need one, an Owner clicks **Create setup token** under **Setup tokens** in claude.ai and enters a name. The token expires after 1 day by default, or after 7 days if that is selected under **Expires in**. It appears only once, so the Owner has to copy it right then.